Commercial leases can run to dozens of pages, and a real estate firm's tool has Claude list every renewal date and fee as JSON. Short leases work. On the longest ones, the parser throws an error on text that stops in the middle of a value, and the log says nothing about why.

The tool uses structured outputs (`output_config.format`), which make Claude's response follow a schema. A response can still end early: the token limit set by `max_tokens` can cut it off, or Claude can refuse. In either case the expected JSON may not be complete.

Order matters for that reason. The code should inspect the response's stop reason first and parse only afterward. In a streamed request, the stop reason is in the `message_delta` event. On models later than Claude 5.5, a stop reason can also signal the rare response that doesn't match the schema.